**Half the company gets the rules**

After a merger, security administrator Fatima supports two groups of Claude Code users. One signs in through claude.ai on a Claude Enterprise plan, and the other goes through Microsoft Foundry. She configured policy in the claude.ai admin console, then wondered how the acquired team would ever receive it.

An organization that mixes API providers should use two delivery channels for managed settings, its Claude Code policy. Server-managed settings cover the claude.ai users. A file-based or plist/registry fallback makes sure the other users still receive managed policy.

For the Foundry group, Fatima can deploy `managed-settings.json` to each machine, or use the `com.anthropic.claudecode` plist on macOS and `HKLM\SOFTWARE\Policies\ClaudeCode` on Windows. The plist and HKLM locations work with any provider and require admin privileges to write.